The top-level `system` field of a Claude API request is the wrong destination for a mid-conversation system message. On models that accept system messages, a caller can add an operator instruction to `messages`:

```json
{
  "role": "system",
  "content": "Plan mode is off. You can edit files."
}
```

With preserved thinking, relocating that message into `system` makes the thinking already in the conversation invalid. Libraries, proxies and gateways must therefore keep a `role: "system"` message at the position the caller gave it.